After a wedding-venue booking assistant gained the Claude API's MCP connector, its progress panel began miscounting. The panel marks unfinished calls by inspecting only `server_tool_use` blocks, the blocks that record tools the API runs, so connector calls never show as outstanding.

Calls through the MCP connector appear as `mcp_tool_use` blocks, and in a mixed turn they behave the same way as `server_tool_use` blocks. A mixed turn is one where Claude also calls a client tool, such as the assistant's own deposit calculator, which the developer's code runs. The response ends with `stop_reason: "tool_use"`, and the `mcp_tool_use` block can arrive with no matching result block. That absence is the only sign that the call is incomplete.

The fix is to apply the same missing-result check to both block types, then continue by returning `tool_result` blocks for the client `tool_use` calls only.